**Is there a way in Claude Managed Agents to put a host in `allowed_hosts` for `web_search` only? I believed entries added for the web tools stayed on Anthropic's side.**

That belief is mistaken. Under `limited` networking, `allowed_hosts` is one list with two effects. It decides which hosts `web_search` and `web_fetch` can return content from, although those tools run on Anthropic's servers, and a host you add for them is also open to the sandbox, the container where the agent's commands run.

```json
{
  "networking": {
    "type": "limited",
    "allowed_hosts": ["docs.example.com"]
  }
}
```

Here `web_fetch` can retrieve pages from `docs.example.com`, and code in the container can reach that host as well. Review each entry as sandbox egress, not only as a web-tool permission.